**Must Python code supply the Claude API version header?**

It does not have to. Each major version of the Anthropic Python SDK has a matching API version, and the SDK sends it automatically. An override is possible for one request:

```python
client.messages.with_raw_response.create(
    max_tokens=1024,
    messages=[{"role": "user", "content": "Hello, Claude"}],
    model="claude-opus-5-6",
    extra_headers={"anthropic-version": "My-Custom-Value"},
)
```

For every request on a client, pass `default_headers={"anthropic-version": "My-Custom-Value"}` to `Anthropic`. Either change carries a risk: the SDK's types might become incorrect, and other unexpected or undefined behavior might follow. The header in question is `anthropic-version`.